Priya runs operations at a logistics firm and has two projects on her desk: a bot that answers routine customer questions and a system that researches complex datasets across several domains. She wonders whether one design could serve both.

Anthropic's guide "Building effective AI agents," in its chapter on common architecture patterns, points away from that. It says a successful implementation depends on picking the right models, technologies and architectural approach, and that a customer support agent for routine queries "needs a fundamentally different design" from a multi-domain research system. Priya should learn the architecture patterns so that she can size the technical complexity of each project to its business requirements. Doing so also helps her avoid over-engineering, which the guide describes as raising costs without returning proportional value.